Claude for Legal, Anthropic's repository of legal agents, skills and connectors, offers all of its contents in two ways from one source. The first is installation as a plugin for Claude Cowork or Claude Code. The second is deployment through the Claude Managed Agents API, behind the user's own workflow engine. The system prompt and the skills are the same on both routes, so the user's choice is about where it runs.